The Zoom Meeting SDK for Windows is designed for four uses, according to the `zoom-meeting-sdk-windows` skill of the partner-built Zoom plugin for Claude. The first is desktop applications, meaning native Windows apps with full UI control. The second is headless bots, which join meetings without a UI. The third is raw media access, for capturing or sending audio and video streams. The fourth is recording meetings, either locally or to the cloud.